**The runner allowlist entry as security boundary**

The allowlist entry for the eval runner command is the security boundary of the `/claude-api hillclimb` loop for Claude-powered apps. It is the user's session-long permission for that command, and anything the command executes runs under this standing approval. Its scope should therefore be the one runner command and nothing wider. The runner's dependencies should also be pinned, using a lockfile and an install command such as:

```bash
npm ci
```